Greeting-card verses for a print shop come from Claude by way of two Go routines: one shows the verse to the clerk as it arrives, and the other gathers it whole for the printer. Both treat leaving the loop as proof of success and never ask whether something went wrong.

Streaming code in the Claude API Go SDK follows its `for stream.Next()` loop with a check of `stream.Err()`. The check is the same whether the loop prints text deltas (incremental pieces of text) or accumulates the final message, so both routines need it.

```go
stream := client.Messages.NewStreaming(ctx, params)
defer stream.Close()
message := anthropic.Message{}
for stream.Next() {
    if err := message.Accumulate(stream.Current()); err != nil { log.Fatal(err) }
}
if err := stream.Err(); err != nil { log.Fatal(err) }
```

In this accumulating version, two errors are examined: the one from `Accumulate` inside the loop and the one from `stream.Err()` after it.